**Q: I'm reproducing the GraphQL call that the TRES Finance swap repricing skill makes. The new fiat value is a money amount, so I send it as a Float, yes?**

No, `newFiatValue` must be passed as a string. The `tres-asc845-swap-reprice-skill` in the TRES Finance plugin for Claude Code uses the `setManualFiatValue` mutation to set a new fiat value on an inflow subtransaction, the received leg of a swap. Its variables are `$id: ID!`, `$newFiatValue: String!` and `$currency: String`. The skill asks for the subtransaction's `id`, `fiatValue` and `isManualFiatValue` in the response:

```graphql
mutation SetManualFiatValue($id: ID!, $newFiatValue: String!, $currency: String) {
  setManualFiatValue(id: $id, newFiatValue: $newFiatValue, currency: $currency) {
    subTransaction {
      id
      fiatValue
      isManualFiatValue
    }
  }
}
```

The Float belongs to a different mutation, `setBatchManualFiatValue`, whose `newUnitValue` argument is a Float.